Should the call that fills the Claude API prompt cache at startup be delivered the same way as live, streamed chat replies? No. It has to be an ordinary non-streaming request, which returns immediately with `content: []`, `stop_reason: "max_tokens"` and a populated `usage` block. Such a pre-warm is identified by `max_tokens: 0`, and the API refuses any request body that contains this pair of fields:

```json
{"max_tokens": 0, "stream": true}
```

The refusal arrives as an `invalid_request_error`. The user-facing requests can go on streaming, and only the warm-up has to drop `stream: true`.